**Technology radar entry: programmatic tool calling (Claude Platform)**

*What it is.* Ordinary tool use sends every tool call back through the model. This feature has Claude write code that calls the developer's tools within a code execution container, so workflows with many tool calls take fewer model round trips, run with lower latency and consume fewer tokens. It needs the code execution tool at version `code_execution_20260120` or later.

*Maturity.* The status is stable. The same status applies on each of its four platforms: the Claude API, Claude Platform on AWS, Claude Models on Google Cloud (Anthropic managed) and Microsoft Foundry (hosted on Anthropic).

*Model coverage.* Nineteen model identifiers support it. The Opus line contributes `claude-opus-5-6`, `claude-opus-5-5`, `claude-opus-5`, `claude-opus-4-8`, `claude-opus-4-7`, `claude-opus-4-6` and `claude-opus-4-5-20251101`. Sonnet support covers `claude-sonnet-5-6`, `claude-sonnet-5-5`, `claude-sonnet-5` and `claude-sonnet-4-6`. From Mythos come `claude-mythos-5-2`, `claude-mythos-5-1`, `claude-mythos-5` and `claude-mythos-preview`. The Fable models are `claude-fable-5-2`, `claude-fable-5-1` and `claude-fable-5`, and `claude-haiku-5-5` completes the set.

*Evidence.* On agentic search benchmarks such as BrowseComp and DeepSearchQA, which exercise multistep web research and complex information retrieval, adding the feature to basic search tools used 24 percent fewer input tokens while improving performance by an average of 11 percent.

*Constraint.* Zero data retention (ZDR) does not cover this feature. It is not eligible because it is built on code execution containers, and data is retained for up to 30 days.